**Am I right that the Zoom plugin's sample poll stores votes per participant rather than as a running tally?**

Yes. In the In-Meeting Apps guide of the Zoom plugin (Anthropic's knowledge-work-plugins repository), the sample poll keeps a `votes` object keyed by the `participantId` read from `zoomSdk.getMeetingContext()`, with the chosen option's index as the value:

```javascript
async function submitVote(optionIndex) {
  const context = await zoomSdk.getMeetingContext();
  currentPoll.votes[context.participantId] = optionIndex;
  broadcastPollState();
}
```

The sample calls `broadcastPollState()` after a poll is created and again after each vote is recorded. Tallies are worked out separately in `getResults()`, which counts the votes for each option and computes that option's percentage of total votes, formatted to one decimal place with `toFixed(1)`.